**Tracking changes to an MCP server's auto-connect settings**

An administrator may configure enterprise managed authorization (auto-connect) while adding an MCP server, adjust it while editing the server, or clear it later. Each of those moments leaves an entry in the Claude Compliance API feed served by `GET /v1/compliance/activities`. The entry points to the affected server through `mcp_server_id` and `mcp_server_name`. Whether the settings were set for the first time, modified or removed, the activity type to look for is the same, `mcp_server_managed_auth_updated`.